A business school lecturer is preparing a class on how software companies adopt AI. He wants an example of one firm that changed its own internal work and also launched something for other organizations, so that students can compare the two directions.

Anthropic's Salesforce case study, originally published Oct 26 2026, fits that outline. It says Salesforce was early to embrace AI and names three moves. First, Salesforce rebuilt how it develops software with Claude Code. Second, it extended Claude to teams beyond engineering. Third, it launched Agentforce to help organizations build, deploy, and govern trusted AI agents.

The lecturer can sort these for the class: the first two concern Salesforce's own workforce, and the third faces outward to other organizations. The description of Salesforce as an early adopter is the case study's own, and his slides should attribute it that way.